Five fields make up `SplitScore` in the hillclimb state schema (v2), the JSON format behind the Claude API skill's eval report. `score` is the number itself. `ci_lo` and `ci_hi` (confidence interval bounds) and `n` are optional numbers, and `significant` is an optional boolean.

```ts
{
  score:  number,
  ci_lo?: number,
  ci_hi?: number,
  n?:     number,
  significant?: boolean,
}
```